Seeing `cma-server listening` in one server's log is not enough evidence that setup is complete. Two more items are required, `workload authorization grants are signed` and the list from `mcp.allowed_hostnames`, and all three have to show up on every server. An operator of self-hosted Claude Managed Agents looks for them after restarting the servers, the step that ends the server setup for workload authorization grants (beta).